**Claude limit resets and the weekly schedule**

A limit reset, the offer that occasionally restores usage on eligible Claude plans, has no effect on when weekly limits renew. After a user applies one, whether it is a five-hour reset, a weekly reset, or a Fable limit reset, the account's weekly limits continue to reset on their usual day and time. The reset restores usage without shifting the regular weekly timing.